Tomasz builds a tutoring app and likes that unfinished Claude replies get continued for him. He worries, though, about one answer continuing many times, and he would like his own code to have a say in each continuation.

`BetaAutoResumeMiddleware`, a beta feature of the Anthropic Python SDK, offers two controls. `max_resumes` is the most times one turn is resumed. `should_resume` is a function that makes the decision each time, and with an async client it can be async. He can pass either of them or both.

```py
from anthropic import Anthropic, BetaAutoResumeMiddleware

client = Anthropic(middleware=[BetaAutoResumeMiddleware(max_resumes=3)])
```

A turn that hits the limit is returned as it is, so his code may still receive an unfinished reply. His tutoring sessions use a message thread from `client.beta.messages.thread(...)`, the beta feature that keeps a conversation on the server, and a thread resumes its turns within these same limits.